**Q: Coming from Claude Sonnet 5.6 to Claude Mythos 5.2, I never touched the effort setting. Can I turn thinking off on Mythos, and will effort stay where it was?**

Neither holds. Claude Mythos 5.2 uses adaptive thinking, in which the model decides how much to think, and that mode is always on. You steer it with the effort parameter.

The default also moves. On the Claude API, effort defaults to `high` for Claude Mythos 5.2, just as it does for Claude Fable 5.2. Claude Sonnet 5.6 defaults to `medium`, and so do Claude Opus 5.6 and Claude Haiku 5.5. Requests that leave effort unset will therefore run at `high` after your switch. Claude Mythos 5.2 is available to verified organizations only.